A task budget is a beta feature that tells Claude Opus 5.6 how many tokens it has for a full agentic loop. Requests that use it must send the `task-budgets-2026-03-13` beta header. Trying task budgets is a recommended change for applications migrating to Claude Opus 5.6 from Claude Opus 4.8, 4.7, 4.6, 4.5, or 4.1.